Contradictory instructions can end graded work in Claude Managed Agents (beta). In the Python event below, which defines an outcome (a task plus the rubric it is graded by), the description and the criterion demand different file formats. Whenever a rubric fundamentally fails to match its task, the session becomes `idle`, and `span.outcome_evaluation_end` carries the `result` value `failed`.

```python
event = {
    "type": "user.define_outcome",
    "description": "Build a DCF model for Costco in .xlsx",
    "rubric": {"type": "text", "content": "- The only deliverable is a CSV file"},
}
```